A two-person team building an irrigation-scheduling product wants to run Claude agents on its own servers. One founder opens the self-hosting documentation and finds a notice about access. The other has a login at a partner company's organization and wonders whether that helps.

Self-hosted Claude Managed Agents requires access, and there are two paths to it. An organization without access requests it by contacting its Anthropic account team. Someone who belongs to a Claude Console organization that already has access signs in to the Claude Console at `https://platform.claude.com`, switches to that organization, and then reloads the documentation page. The second founder's login helps only if the partner's organization already has access. Otherwise the team's route is the account team.